**`incomplete_content`**

`incomplete_content` is an optional array in responses from Claude's beta Messages API. It holds the block that was left out of `content` because the response stopped before that block finished. The array is `[]` when no block was left out or when the block is not shown. It is also `[]` in the `message_start` event of a stream, and a streaming client builds the list itself from the block that closes with `incomplete: true`. Do not send an item from this array back in a request.